**Q: For a modern cloud ERP, is building a small wrapper around the vendor's API the usual route?**

Yes, according to the seven-tier access ladder in the Claude for Manufacturing plugin's custom-connector skill. Tier 3, a documented API with a scoped custom MCP wrapper, is described as the usual answer for modern cloud ERP and QMS (quality management) systems. It comes after two higher rungs, a vendor MCP and a community MCP, since the ladder stops at the highest rung that works. The wrapper is meant to be thin: it covers only the entities the plugin's skills actually need, not the whole API.